**Q: We're a Claude Enterprise org. Is there one API call that shows which of our roles give access to a particular connector?**

Yes. The List Connector RBAC Roles endpoint of the Connectors API (in beta, Claude Enterprise organizations only) answers that for one Connector at a time:

```
GET /v1/organizations/connectors/{connector_id}/rbac_roles
```

You put the Connector's ID in the path as `connector_id`; these IDs carry the prefix `mcpsrv_`. The response tells you what each of your organization's RBAC Roles grants for that Connector, so you start from the connector and read across the roles. Send the beta header `anthropic-beta: ce-connectors-2026-09-16` with the request, because without it the endpoint returns `404`.